`--plugin-dir` is the Claude Code flag that loads a plugin for one session without installing it. It expects the plugin's root directory, meaning the folder that holds `.claude-plugin/plugin.json` along with component directories such as `skills/`:

```bash
claude --plugin-dir ./my-plugin
```

A marketplace root is the wrong target for this flag. Given one, Claude Code skips `marketplace.json`, so any plugin stored under `plugins/` stays unloaded, and no error message is shown. Either pass the folder of a single plugin or add the marketplace.